Lena, a university lab coordinator, gets a message from someone in another department whom she has never met. It contains a link to an "inventory tool" made in Claude Cowork months before August 2026. Since the link comes from inside the university, she is inclined to click without thinking.

Caution fits better here. The tool is a live artifact, an artifact made in Cowork before August 19, 2026, and shared artifacts should be opened only when they come from trusted people. Someone else's artifact deserves the same treatment as a file from an unknown sender. Anyone in an organization who has the link can open a live artifact, and once Lena opens it, it connects to her connectors and data sources, not the sender's. She leaves it closed until she knows and trusts who sent it.